Among the skills in the Novu plugin, which is listed in the Claude marketplace for building multi-channel notifications with Novu, two areas stand apart from workflow design and Dashboard content. One is defining notification workflows in code using the package `@novu/framework`. The other is connecting a Novu managed agent to a channel.